**Design note: saved logins and browser sessions are separate in Claude**

Claude's saved logins (beta, rolling out gradually on Pro, Max, and Ultra plans in the US) store website credentials that Claude uses to sign in for you. A stored credential is one thing, and a signed-in session on a site is another. Saving a login and signing in are separate actions, so they end in different ways.

After Claude signs in, the browser it used can stay signed in until the site ends the session or someone signs out. How long depends partly on the browser:

| Browser | Can stay signed in |
|---|---|
| Cloud browser (Claude and Claude Duet), which runs on Anthropic's servers | Up to seven days after its last use; in Claude Duet, across your chats and tasks |
| Built-in browser in Claude for Mac | In future sessions on that computer |

Because of this separation, several cleanup actions do less than people expect:

- Removing a saved login permanently deletes its password, site, and username, yet leaves Claude signed in wherever it already is.
- Deleting a Claude chat clears that chat's cloud browser only. Claude Duet's browser, the built-in browser in Claude for Mac, and the saved login are untouched.
- Selecting "Delete data" in Claude Duet leaves the saved logins in place. Claude and Claude Duet share one set of them, and this action turns off "Always allow" (the mode in which Claude signs in without asking) for every login, so Claude asks before using them again.

To end a session, ask Claude to sign out of the site, or take control of the browser and sign out yourself.